**Questions and answers: what geographic routing costs for Claude**

**Does restricting geography raise the price on Amazon Bedrock?**
Yes, for Claude 4.5 models and beyond. Beginning with Claude Sonnet 4.5, Claude Haiku 4.5 and Claude Opus 4.5, Bedrock has global endpoints and regional endpoints. Global ones route dynamically to maximize availability. Regional ones guarantee that data is routed through specific geographic regions, and they cost 10 percent more than global.

**What does Claude Models on Google Cloud (Google managed) offer?**
For the same models, it provides global endpoints and multi-region endpoints, the latter routing dynamically inside a geographic area. Regional endpoints are offered for Claude Sonnet 4.6 and earlier models. Multi-region and regional endpoints both include the 10 percent premium over global.

**How is geography chosen on Claude Platform on AWS?**
The `inference_geo` parameter controls it. For Claude 4.6 and later models, the value `"us"` brings a 1.1x pricing multiplier, and the default value `"global"` is billed at standard pricing. Usage rated at $100 under the default would be rated at $110 with `"us"`.

**Are Amazon Bedrock and Claude Platform on AWS priced the same way?**
They are separate platforms. Bedrock is partner-operated, so the cloud provider invoices you and publishes the official prices, as is also true of Claude Models on Google Cloud (Google managed). Anthropic operates Claude Platform on AWS, Claude Models on Google Cloud (Anthropic managed) and Claude in Microsoft Foundry, and these are billed through a marketplace.

**What is the default on the first-party Claude API?**
It is global.